**Quick way to verify my Claude connector's download before involving Claude Code?**

Use curl. For the experimental MCP files extension (`io.modelcontextprotocol/files`), call your tool with a `tools/call` request for a file of at least 300 bytes whose content doesn't repeat. Take the URL of the download target from the result's `_meta` and fetch it twice with `curl`: once whole, and once with `--range 100-199`. If the URL is single-use, get a new one for the second fetch.

Storage that serves parts responds to the first fetch with `200`. It responds to the second with `206` and the file's bytes 100 to 199.